# Reference Card: Where Each Anthropic Terraform Provider Value Comes From

The beta `anthropics/anthropic` Terraform provider gathers its settings from several places. This card shows which place governs which value.

| Value | Comes from |
|---|---|
| Organization (Claude API) | The `organization_id` argument in the provider block, and nowhere else |
| The organization ID itself | A UUID on the Claude Console's Organization settings page, also printed by `ant auth status` after a login |
| Workspace (Claude API) | The credential, with one exception described below |

**Organization.** Because only the provider block sets `organization_id`, an environment variable reaches it indirectly, through a declared Terraform variable:

```hcl
variable "organization_id" {
  type = string
}

provider "anthropic" {
  organization_id = var.organization_id
}
```

```bash
export TF_VAR_organization_id="<organization UUID>"
```

The argument is required on the Claude API. It is refused when `platform` is `"aws"` (Claude Platform on AWS) or `"google_cloud"` (Claude Models on Google Cloud, Anthropic managed), and it is left out when `platform` is `"bedrock"` (Claude Managed Agents on Amazon Bedrock).

**Workspace.** On the Claude API, `workspace_id` is optional and does not pick the workspace. If it names a workspace other than the credential's, the provider stops. Starting with provider 0.2.0, an API key that isn't scoped to a workspace acts in the one that `workspace_id` names. That exception does not cover Admin API keys.

**A variable that must be absent.** With `platform = "bedrock"`, the provider stops if `AWS_BEARER_TOKEN_BEDROCK` is set, so unset it first. On that platform Terraform must also run as an IAM role, not as an IAM user.